**Q: My harness appends a reminder as a system message once a tool call returns. Claude Opus 5.6 sometimes carries on as though it weren't there. Should I move the reminder into the main system prompt instead?**

Try changing how the message begins. When Claude Opus 5.6 ignores a system message that follows tool results, the recommended pattern is to open that system message with an introductory line, ahead of the instruction itself. Anthropic's system messages guide covers the pattern.

Moving the reminder into the main system prompt of a running conversation brings its own risk. Editing the system prompt mid-conversation can fail the prefix check and return a 400 error, so system prompt changes belong in new conversations only.